A developer is building the backend for a recipe-sharing app in Go. Users attach scanned cookbook pages, and she wants to upload each scan to Claude once and point to it in later requests. An old blog post told her to look for a beta namespace and a special header, and she is unsure whether that still applies.

The Claude Files API fits this job, and it is out of beta. In the Anthropic Go SDK it lives under `client.Files`, and calls need no beta header. The one condition is the SDK version: using the Files API this way requires Go SDK 1.65.0 or later. If her project pins an earlier release, she should upgrade first, then call `client.Files.Upload` directly.

```go
meta, err := client.Files.Upload(ctx, anthropic.FileUploadParams{
    File: anthropic.File(f, "upload_me.txt", "text/plain"),
})
```

Here `f` is an opened file.